**What `configs` does with an unknown MCP tool name**

`configs` (C#, Go: `Configs`) holds an MCP toolset's per-tool entries in Claude Managed Agents on Amazon Bedrock (beta). Give an entry a name that matches no tool and three things follow. The request raises no error. The entry is still visible when you read the agent back. The tool you meant to configure follows the toolset's `default_config` (Java, PHP: `defaultConfig`; C#, Go: `DefaultConfig`). An entry named `search_tickets` would behave this way if the AgentCore Gateway lists the tool as `tickets___search_tickets`.